Eight methods are labeled "Required by ALL versions" in the meeting listener example that the Zoom plugin for Claude gives for Zoom Windows SDK v6.7.2.26830, in its guide "Common Build Errors and Solutions". They are `onUserNetworkStatusChanged`, `onMeetingFullToWatchLiveStream`, `onMeetingTopicChanged`, `onAICompanionActiveChangeNotice`, `onSuspendParticipantsActivities`, `onMeetingParameterNotification`, `onMeetingStatisticsWarningNotification` and `onMeetingStatusChanged`. All eight are pure virtual methods that a listener class has to override, and the interface that declares them is `IMeetingServiceEvent`.